The `CLAUDE.md` of anthropic-sdk-rust, Anthropic's Rust SDK, sets these layout and formatting rules for hand-written code:

- A module that has a folder is `foo/mod.rs`, never `foo.rs` beside `foo/`.
- Imports from one crate are a single `use` statement, which is rustfmt's `imports_granularity = "Crate"`.
- The contents of `json!` are formatted as JSON: `{ "a": 1 }` on one line if it fits, otherwise one key or item on each line.
- `#[path]` is not used.
- An `allow(dead_code)` carries a reason that says when it can go.